Before approving a deployment for a Claude-powered warehouse inventory bot, a cloud reviewer asks a plain question: who exactly can step into these roles from outside our AWS account?

The trust policies answer it. For Enterprise Frontier Safeguards customer-owned storage on Amazon S3, the beta feature that keeps Sealed Safety Data in your own bucket, each IAM role admits a caller only when all of these hold:

- The caller is a role in Anthropic's AWS account, `804820989669`.
- Its name begins with `anthropic-storage-broker-`, or with `anthropic-review-broker-` in the case of the review role.
- It belongs to Anthropic's AWS organization.
- It supplies your external ID.
- It supplies a source identity from the set permitted for that role.

The reviewer can read each role's full policy in the setup file that the Claude Console provides and check these conditions there.